Two clients of the same planner have no policy document and no assigned model. One said in a meeting, "keep equity under 70%". The other said only "moderate". The planner asks whether either remark can be used in a review. In the Claude for Financial Advisors plugin, the portfolio-rebalance-review skill treats a risk tolerance captured in meeting notes as weaker than a policy document, so Claude is told to quote it as stated, with its date. Its form decides its use. A tolerance with numbers, like the first client's or "no more than a 15% drawdown", is a usable reference, and a figure is framed as within or outside it. A word such as "moderate" or "conservative" has no band to be within. Claude is to quote it beside the figure as context and compute no verdict, and the advisor reads the two together and makes the call.